The MCP Enterprise Interest Group, which documents what enterprises lack when running the Model Context Protocol in production, has a defined route for transport-level needs. It bundles these non-functional requirements, such as latency and horizontal scaling, and provides them as input to the Transports WG (Working Group), one of the related Working Groups named in its charter.